A two-person startup sells scheduling software to dental clinics, and the founders cannot say which features their customers use. They have a working codebase but no usable analytics data, and neither has set up event tracking before.

Product Tracking Skills, a plugin listed in the Claude plugin marketplace, is aimed at this gap. Its listing describes it as "AI agents making SaaS products data-ready" and as a complete AI-powered workflow for product analytics instrumentation, which means adding the code that reports what happens in a product. The workflow does three things: it scans the codebase, builds a tracking plan, and generates code. According to the listing, the plugin takes a product from zero to fully instrumented, which matches where the founders are starting.